Signature checks never match on a dental supply distributor's Python screening service. Its developer parses the incoming JSON, serializes it again and hashes the result.

That round trip is the bug. For Inference hooks, the Claude Enterprise feature in which Anthropic calls the organization's AI security server, the HMAC-SHA256 covers `{webhook-id}.{webhook-timestamp}.{raw body bytes}`. It must be computed over the body exactly as received, before any parsing or re-encoding.

The `webhook-signature` header holds one or more space-separated `v1,<base64>` values. The server accepts the request if any of them matches, using a constant-time comparison. Here `body` is the raw bytes, `key` is the decoded signing secret, and the other names hold the three header values:

```python
payload = f"{message_id}.{timestamp}.".encode() + body
expected = b"v1," + base64.b64encode(hmac.new(key, payload, hashlib.sha256).digest())
ok = any(hmac.compare_digest(expected, c.encode()) for c in signatures.split())
```